**How to provision and update the agent for the assistant-ui Managed Agents quickstart**

This guide covers the by-hand setup of the spreadsheet analyst in `managed-agents/assistant-ui` of anthropics/claude-quickstarts. It uses `ant apply`, which needs the `ant` CLI 2.0 or later (`brew install anthropics/tap/ant`).

```bash
ant auth login
ant apply agents environments
npm run dev
```

1. **Authenticate.** Run `ant auth login`. As an alternative, export `ANTHROPIC_API_KEY` and also put it in `.env` for the app.

2. **Create the resources.** `ant apply agents environments` is a one-time step that produces one agent and one environment (the agent's sandbox). The agent comes from `agents/spreadsheet-analyst.md`: the frontmatter sets the model and tools, and the prose below it is the system prompt. The sandbox comes from `environments/spreadsheet-analyst.yaml`. The command shows its plan, creates both resources after you approve, and writes their IDs to `claude-lock.json`, which the app reads.

3. **Start the app.** After `npm run dev`, open http://localhost:3000 and drop in `sample_data/sales.csv`.

4. **Change the agent later.** Edit the agent's file and run `ant apply` with no arguments. This publishes a new version of the same agent, and the next session picks it up.

5. **Decide what to do with the lock file.** The claude-quickstarts repository ignores `claude-lock.json` because each reader creates their own resources. The quickstart's README advises committing the file in a project of your own.